`session.status_idled` is the webhook counterpart of the stream event `session.status_idle` in Claude Managed Agents (beta). A webhook subscriber matches the name ending in "d" to learn that a session went idle. Code that reads the session event stream matches `session.status_idle`, the event for an agent that finished its current task and is waiting for input. Webhook event types are listed separately from stream event types, and some of the names differ, so check each webhook name against the webhook list.